**The drop count is frozen until the first-break pair is clean**

The drop count is the number of `thinking` blocks that the replay probe sees dropped when it replays test conversations against a Claude API model with preserved thinking, such as Claude Fable 5.2. It cannot move as long as any history edit survives on a conversation's first-break pair, the two requests where reasoning first broke. One correct fix among several therefore produces identical breaks in a probe run, and that is no ground for a revert. Judge individual fixes by the `prefix_diff.py` output for the pair, and save the end-to-end probe for when every line is cleared.